**`ref` and `path` for git marketplaces**

`ref` and `path` are fields of a git-hosted plugin marketplace entry in Claude Desktop on 3P. `ref` selects what to fetch and accepts a branch, a tag, or a full 40-character commit SHA. `path` names the subdirectory that contains `.claude-plugin`, for repositories that don't keep that folder at the root. This entry uses a commit SHA:

```json
{
  "source": "github",
  "repo": "acme-corp/claude-plugins",
  "ref": "a1b2c3d4e5f6a7b8c9d0e1f2a3b4c5d6e7f8a9b0"
}
```